**Q: I'm in-house with one client. I tried `/corporate-legal:matter-workspace` and was told matter workspaces are off. I take it nothing is broken?**

That's right. The `matter-workspace` skill in Anthropic's claude-for-legal corporate-legal plugin tells Claude to begin by reading `~/.claude/plugins/config/claude-for-legal/corporate-legal/CLAUDE.md` and checking the `## Matter workspaces` section. If `Enabled` is `✗`, Claude is to explain the situation rather than raise an error, because the disabled state is the expected one for in-house users. The explanation includes a suggestion for anyone who actually works across multiple clients: re-run the setup interview and select a private-practice setting.

```
/corporate-legal:cold-start-interview --redo
```

Otherwise, the skill's message says, "you don't need `/matter-workspace` at all."